The size of a vulnerability decides its route. When one patch covers it, a person opens the suggested fix in Claude Code on the Web, reviews it and puts it through PR review, where the proposing agent cannot approve its own work. When it is broader, for instance an architectural weakness or a pattern recurring across services, it becomes an `intent.md` planning document that enters at Stage 1: Plan. Triage uses each finding's confidence rating, and dismissals carry a reason so they do not reappear as new next run. Anthropic's AI-native SDLC playbook of August 2026 gives this guidance for Claude Security.